**Rotating the token of a secret reference**

Rotation of a secret reference, the `secret:<id>` pointer to a value held by Claude Code's self-hosted Agent Proxy, follows a fixed order:

1. Store the new token the same way as at setup.
2. Make sure the proxy is using the new value.
3. Repeat the session test: from a new session on one of your runners, request a read-only path that answers 401 without the token, and expect 200.
4. Revoke the old token.
5. Run the test one more time.